**Q: I'm new to Claude and a coworker mentioned "Whiteboards." Is that a solo sketching tool, or something a group uses?**

Anthropic presents it as something a group uses. Claude Whiteboards, released in beta on November 10, 2026, gives a team one shared board where the people and Claude brainstorm together. Anthropic's changelog lists it as part of the Claude product and files it under the Artifacts feature. Claude contributes to the board alongside the people on it: the changelog's illustration shows two sticky notes on a shared whiteboard, one written by a person named Theo and one by Claude, with reaction stickers.